**Q: Why would Rakuten staff talk to AI agents by voice on a phone? Typing a clear brief seems more precise to me.**

Yusuke Kaji, General Manager of AI for Business at Rakuten, took the opposite view when discussing the company's use of Claude Managed Agents with Anthropic. He said, "Information density tends to be sparse in written communication." Rakuten natively supported mobile so that employees could speak to agents, which in Kaji's account captures more detail about the problem to be solved and allows tasks to be assigned on the go. He also tied this to Rakuten Mobile, the company's mobile communications business. Rakuten democratized the telecom industry, Kaji said, and could now use that mobile network to democratize innovation with AI agents.